A theater's website lives in Git, and an agent is meant to update its season pages. The agent keeps writing brand-new pages from scratch because it finds no site files, while the calling application logs nothing unusual. On a self-hosted Claude Managed Agents server, one cause is how the worker, the process that runs the session's tools, was started in the custom sandbox image.

Cloning is done by a wrapper script, `cma-with-repositories`, which clones one session's repositories before the worker begins. Without it the session proceeds with no repository, and no error reaches the client. The start command should look like this, where `...` stands for the worker's arguments:

```bash
cma-with-egress cma-with-repositories ant beta:worker run ...
```

The exception is an image that runs `kubernetes/sandbox/worker.sh` from the release archive, which already launches the worker behind both wrappers.